The memo that Leo got back was accurate about indemnification law in general but said nothing about his client Acme's situation. He had asked the legal question without supplying the facts.

A working folder in Claude Cowork solves this. Leo puts three things in one folder on his machine: the research request, the relevant facts and a prior memo in his house format. For example, a folder `Research / Acme-Indemnification-Q` could hold `research-request-and-facts.docx` and `memo-template-house-format.docx`. In the Claude desktop app he clicks **+ Add folder** and selects it. Claude reads from that folder and writes the memo back to it. Because the request and facts sit there, the memo applies the law to Acme's situation and doesn't stop at restating it in the abstract.